Sofia's chat client asks the user one question for a tool, sends the answer, and then treats whatever comes back as finished. It breaks when a tester marks a bug as a duplicate and the server responds with a second question.

The server's behavior is valid under Model Context Protocol SEP-2322, Multi Round-Trip Requests (Final, created 2026-02-03). A server may answer a retried tool call with another `input_required` result, meaning the request is still incomplete, when an answer triggers a further requirement. In the Azure DevOps example, the Resolution "Duplicate" requires a "Duplicate Of" work item ID. One logical request thus spans several rounds of elicitation (asking the user for input), and each `tools/call` has a new JSON-RPC id: 1, 2 and 3 in that example.

Sofia's client should read `resultType` on every result and retry after each `input_required`; a missing `resultType` means `"complete"`. The current MCP specification supersedes the SEP where they differ.